**How do I tell the naming collisions apart? The HTTP status looks identical.**

Read `error.details.error_code`. The Claude Enterprise Plugins API has two name-conflict codes, both returned with 409:

- `plugin_name_taken`: the marketplace already holds that plugin name. `details.plugin_id` is the plugin holding it, though the field can be absent.
- `skill_name_taken`: the plugin is in the library marketplace, and one of its skills has the name of an organization skill. `details.skill_name` names that skill.

The `details` object for the first looks like this:

```json
{
  "error_code": "plugin_name_taken",
  "plugin_id": "plugin_01Hq3vX8kZcN2mB7pR4tY9wL"
}
```

A 409 can also mean that a content scan is still processing or that a conflicting upload is in progress.